A screenwriting tool that currently calls `claude-fable-5-1` is adding an "export treatment as a Word file" option. Its developer suspects that Anthropic's ready-made document packages might be limited to Opus, Sonnet, and Haiku, which would force a model switch for that one feature.

The supported list is broader. The Word package is the `docx` Agent Skill, a pre-built folder of instructions, scripts, and resources, and Agent Skills through the API also support these models:

- Fable: `claude-fable-5-2`, `claude-fable-5-1`, `claude-fable-5`
- Mythos: `claude-mythos-5-2`, `claude-mythos-5-1`, `claude-mythos-5`, `claude-mythos-preview`

Since `claude-fable-5-1` is among them, the export can stay on it. The Messages API request adds `{"type": "anthropic", "skill_id": "docx", "version": "latest"}` to `container.skills` and places the code execution tool, which Skills require, in the `tools` array.